`tool_progress` heartbeats, marked `heartbeat: true`, are periodic frames that long-running tools emit in the Claude Agent SDK for TypeScript. Version 0.3.257 changed Agent tool calls to emit them too, like other long tools. One rule accompanies the change: heartbeat frames never clear a `subagent_retry` indicator, so such an indicator remains in place while heartbeats keep arriving.